Before a translation-workflow tool can start its first session with a Claude agent, it needs a second ID alongside the agent's. The Rust developer has the agent ready but nothing to pass to `.environment_id(...)`.

The missing piece in Claude Managed Agents (beta) is an environment, a named cloud configuration that includes the network settings. In the Rust SDK (the `anthropic` crate), the types come from `anthropic::types::beta::environments`. `EnvironmentCreateParams::new` takes the name, and `.config(...)` takes the cloud configuration:

```rust
use anthropic::types::beta::environments::{
    BetaCloudConfigParams, BetaLimitedNetworkParams, EnvironmentCreateParams,
};

let network = BetaLimitedNetworkParams::new();
let params = EnvironmentCreateParams::new("my-dev-env")
    .config(BetaCloudConfigParams::new().networking(network));
let environment_id = client.beta().environments().create(params).await?.id;
```

Here `client` is the SDK client, and any hosts the agent needs go in `.allowed_hosts([...])` on `network`. This code should run in setup, with `environment_id` stored for later. Version-controlled files synced with `ant apply` are the recommended way to define environments.